**Left a server out of `allowedMcpServers` in Claude Code. That blocks it even if it's a managed one, right?**

No. In Claude Code, `allowedMcpServers` governs only the MCP servers that users add themselves. A server that your organization provides to every user through the `managedMcpServers` managed setting falls outside that list, so omitting it from `allowedMcpServers` doesn't turn it off. To keep a managed server off, use `deniedMcpServers`. The division of work is that `managedMcpServers` supplies HTTP or SSE servers to everyone, `allowedMcpServers` applies to what users add on their own, and `deniedMcpServers` is the setting to use when one of the managed servers should stay off.